**So whoever clicks join first in a Zoom Video SDK for Web session becomes the host, right? And I figured passwords were up to each user.**

Neither is quite right. The video-sdk skill of the partner-built Zoom plugin, in Anthropic's knowledge-work-plugins repository, treats starting a session and hosting it as separate matters. The session begins when the first user joins, but the host is the user whose JWT, the server-issued token passed as `signature`, has `role=1`.

The session password is optional, and once the host has set one, it is required for all users. Each of them passes it as the last argument:

```javascript
await client.join(topic, signature, userName, password);
```